**Q: A teammate wants only some of the edits from our `/claude-api hillclimb` run. How do we tell which ones are safe to drop?**

The final report tags every change currently applied to the Claude app's codebase with one of two labels:

- `[REQUIRED]` marks a fix for something broken, for example a parameter that errors on the target model.
- `[TUNE]` marks a judgment call that raised the eval score but that someone could reasonably decline.

Beside the tag, each change carries its one-sentence "why", taken from `change.md`, the note written for the round in which the change was made. The tags exist so the diff can be accepted selectively: your teammate can keep the `[REQUIRED]` fixes and decide on each `[TUNE]` item by reading its reason.